# Design Note: What the Application Does and What Claude Haiku Does

The Claude Cookbook's Python recipe "Summarizing web page content with Claude Haiku" (March 13, 2024) splits URL summarization between the application and the model. The application fetches the page and builds a prompt from it. Claude Haiku (`claude-haiku-5-5`), reached through the Claude API, writes the summary.

**Retrieval belongs to the application.** The download is an ordinary HTTP request made with the `requests` library, with a `headers` dictionary and `timeout=30`. The pipeline continues only on status 200; on any other status it reports the code and terminates.

```python
response = requests.get(url, headers=headers, timeout=30)
if response.status_code == 200:
    page_content = response.text
else:
    print(f"Failed to fetch the web page. Status code: {response.status_code}")
    exit(1)
```

**No cleaning stage sits in the middle.** The value of `response.text` is assigned to `page_content` and used as it arrived. The recipe doesn't parse it or strip anything out. In the recipe's run on the Wikipedia article about the 96th Academy Awards, `claude-haiku-5-5` took that unprocessed text and returned a concise summary covering the winners, the ceremony and its reception.

**The prompt has two parts in a fixed order.** The page comes first, wrapped in `<content>` tags, and the instruction follows it. Both parts form one string, which becomes the content of a single user message.

```python
prompt = (
    f"<content>{page_content}</content>Please produce a concise summary of the web page content."
)
messages = [{"role": "user", "content": prompt}]
```

That `messages` list is what the final step hands to the Claude API.